**What unique key should identify a placeholder in a Compliance API Security posture reconciliation? I assumed the control ID always does it.**

The control is enough for three of the four kinds. A placeholder stands in for what your stored Activity Feed events or the Security posture endpoint lacks, and its key depends on the decision-table row:

- Row 10 (attestation in the response, no matching stored activity): the control plus `attested_at`.
- Row 9 (stored `accepted_risk` activity, `attestation` is `null`, `status` is `passed`, `matches_profile`, or `exceeds_baseline`): the control only.
- Row 11 (your store lacks a `control_failed` attestation): the control only.
- Row 15 (`attestation` is `null`, most likely cleared): the control only.